**Create Plugin**

Create Plugin is the endpoint of the Claude platform's beta organization Plugins API that makes a new Plugin:

```
POST /v1/organizations/plugins
```

The caller uploads the files of a version, and the request creates two things together: the Plugin and its first version, built from those files. The resulting Plugin is organization-owned, meaning it belongs to the organization rather than to an individual member.